Before approving next sprint's work, Hannah, an engineering manager at a fitness-class startup, asks her team what must be in place so that Zoom can save class recordings into the company's own cloud storage.

For Bring Your Own Storage (BYOS), the Zoom Video SDK feature that writes cloud recordings directly to Amazon S3, the Zoom plugin for Claude lists three prerequisites:

- A Video SDK account with the Cloud Recording add-on plan. Universal Credit plans include it.
- An AWS account with administrator access.
- An Amazon S3 bucket.

The bucket is the first setup step: it is created as a private bucket with "Block all public access" enabled. Hannah's team therefore checks the Zoom plan, finds out who holds AWS administrator access, and creates the bucket before turning BYOS on in Zoom's portal.